The Compliance API Activity Feed dropped file names, project document names, and artifact titles on September 24, 2026, and the removal reached backward. File, project document, and artifact activities recorded before that date also returned `filename` and `title` empty or omitted. The name or title could still be looked up by the ID on the activity, using a Compliance Access Key with the `read:compliance_user_data` scope.